**In the Zoom Windows Meeting SDK, I assume every `GetMeeting...Controller()` call returns a type starting with `IMeeting`, so captions and emoji reactions would follow suit?**

They don't. In the code shown by the Zoom plugin's architecture guide (Anthropic's knowledge-work-plugins repository), these two controller interfaces drop the "Meeting" prefix even though their getters on the meeting service keep it. Closed captions use `IClosedCaptionController*`, returned by `GetMeetingClosedCaptionController()`, and emoji reactions use `IEmojiReactionController*`, returned by `GetMeetingEmojiReactionController()`:

```cpp
IClosedCaptionController* captionCtrl = meetingService->GetMeetingClosedCaptionController();
IEmojiReactionController* emojiCtrl = meetingService->GetMeetingEmojiReactionController();
```